**Aptus.AI - NextOS: legal research through an AI assistant**

Aptus.AI - NextOS is a plugin listed in the Claude marketplace. It brings the Aptus.AI legal platform into an AI assistant, and what it currently supplies is the legal research capability of NextOS.

A user works with the plugin by asking in natural language. Three kinds of request are supported. The user can name a law, a regulation or a supervisory document and ask what it provides on a particular point. The user can give the citation of a court ruling and ask what the ruling holds. The user can also describe a question without naming any source and ask which legislation and case law bear on it.

Whatever the request, the answer takes the form of a report, written in the user's language, which may be Italian, English or French. The report sets out what each source provides, supports this with short verbatim quotations, states the in-force status of the act, and links to the full text on the Aptus.AI platform.

The work is divided between the connector and the assistant. The plugin's listing puts it in one sentence: "The connector retrieves and reports; your assistant draws the conclusions." Finding the legal material and reporting its content is the connector's part. Reasoning from that material to a conclusion is left to the assistant that the connector is attached to.